A backend engineer at an outdoor-gear shop has cloned Anthropic's `anthropics/commerce-agents` repository and wants to find the code that runs one exchange between a shopper and the assistant when it calls Claude through the Messages API. The repository holds two agents, three ways to run them and several demos, so the starting point is not obvious.

The directory to open is `shopping-agent/runtime-messages-api`, installed as the package `shopping_agent_runtime`. It implements the shopping agent's turn loop on the Messages API. Its module `orchestrator.py` holds the `ShoppingAgent` class, which has a constructor, `stream_turn` and `update_memory`.

```python
from shopping_agent_runtime import ShoppingAgent
```

To see the class in use, the engineer reads `examples/demo_common/storefront.py`. The repository's four example APIs are host applications built around this runtime, so they show the part that the shop's own server would play.